**Q: I already use `claudeMdExcludes` in Claude Code. Despite the name, it should cover `AGENTS.md` too, shouldn't it?**

It does. `claudeMdExcludes` is a setting of the Claude Code engine, and it exists for user, project and local instruction files. It also applies to the `AGENTS.md` files read by agents-md, the built-in plugin that treats `AGENTS.md` as project instructions the way Claude Code treats `CLAUDE.md`.

The setting is separate from the plugin's own option, `instructionFiles`. That option chooses the mode, for example `claude-md-and-agents-md` to load both kinds of file, while `claudeMdExcludes` belongs to the engine and reaches the `AGENTS.md` files the plugin reads.